Which number shows that rounds of eval-driven tuning made a Claude-powered app better? Train scores cannot carry that claim, because the train cases are the ones studied while choosing changes. The claim rests on test cases held out from that process: one score before any change, one for the version that won, each with its confidence interval, and the gap between the two. The `/claude-api hillclimb` workflow reports this baseline-versus-winner test comparison as its headline, and train gains appear beneath it as support.